**Which MCP version a new server should target**

Deshawn, a computer science student, is starting a weekend project that exposes his chess club's match results to an AI application. Tutorials he has bookmarked show different dates in their examples, and he does not know which one is up to date.

The current Model Context Protocol (MCP) version is `2026-07-28`. It is the revision marked Current, meaning it is ready for use and may still receive backwards compatible changes without the identifier changing.

In this version each request states its protocol version in its `_meta` field, so requests sent to Deshawn's server at the current version carry:

```json
"_meta": {
  "io.modelcontextprotocol/protocolVersion": "2026-07-28"
}
```

A tutorial that shows `2025-11-25` or an earlier date describes one of the older handshake-based revisions of MCP.